Covered Models on Claude Platform on AWS, such as Claude Opus 5.6, require 30-day data retention unless an organization qualifies to use them under Zero Data Retention (ZDR). The Anthropic account representative can say whether it qualifies. If the answer is no, two paths remain: keep workloads that need ZDR on a model that lacks the 30-day requirement, or review the other ways to use a Covered Model.